Tray iPaaS is a plugin listed in the Claude marketplace at claude.com/marketplace/plugins/tray-ipaas. Its listing says that it lets users build, run, and validate Tray workflows in natural language, so a person describes the work in ordinary words. The plugin carries one stated condition on where it applies: it is for Tray workspaces in the US region.